**Q: For a quick morning check on Google Ads, is google-ads-daily-ops the right skill in HireOtto Marketing Skills?**

It is. HireOtto describes `google-ads-daily-ops` as meant for operational reviews done daily or over a short period, which matches a morning check. This skill, included in the HireOtto Marketing Skills plugin for Claude, checks four things in Google Ads: interruptions in delivery, changes in spend, serving diagnostics, and the pacing of shared budgets. An audit of account structure and campaign settings is a separate task, handled by the plugin's `google-ads-account-health` skill.